A retailer builds its product-tagging pipeline on Claude Models on Google Cloud (Anthropic managed). An engineer wants the pipeline's data encrypted with the retailer's own key. She has started asking who the Organization Admin is, and has filed a request for a storage bucket.

Neither is needed for a customer-managed key (CMEK) on this offering. The feature lets Anthropic encrypt your data with a key that you hold, and on Claude Models on Google Cloud (Anthropic managed) the setup differs from the standard one:

- Open the Claude Console from the Google Cloud console.
- Follow the steps for your own key in "Add cloud resources".
- Hold `roles/claude.admin`, which is required instead of Organization Admin.

A bucket isn't required in order to use a key. She can withdraw the bucket request and ask for `roles/claude.admin`.